Would it be a summary or the real exchange? A developer at a ski resort operator asks this before building a bot that posts interesting Claude Code sessions to a team channel.

For Claude Enterprise organizations, the Compliance API returns the real exchange. `GET /v1/compliance/apps/sessions/local/{session_id}/messages` rebuilds the transcript of a local session (one run on a user's machine) from the Claude API calls captured while it ran. The result holds user prompts, assistant text, tool calls, and the text portions of tool results. Non-text parts of tool results are left out. The text arrives as it was sent, apart from size truncation.

"As sent" includes secrets. The endpoint does not redact credentials, URLs, or personal data, so a token that appeared in a file Claude read is in the transcript too. The bot should treat transcripts as sensitive instead of forwarding them unreviewed.